Ingrid connected her company's GitHub organization to Claude Code this morning. She has refreshed claude.ai/analytics/claude-code a dozen times since, sees no pull request figures, and is about to redo the whole setup.

Waiting is the first step. Contribution metrics, the public beta feature on Claude for Teams and Claude for Enterprise plans that shows pull requests and lines shipped with Claude Code assistance, do not fill in immediately. Data typically appears within 24 hours after enabling, and it then updates daily. If the dashboard displays a "Data processing in progress" message, Ingrid should check back in a few days. Should the data still be missing after that, she asks a GitHub admin to confirm that the Claude GitHub app is installed on the organization's GitHub account. The app is available at github.com/apps/claude.